**Do I put the vault in the agent definition?**

*My vault has a credential for an MCP server. I assumed I'd attach it to the Managed Agents agent, but where does it go?*

It goes on the session. The agent definition only lists the MCP server as usual, because credential wiring happens at session creation time. In the Python SDK, with an existing `agent`, `env` and `vault` (the per-user credential container):

```python
session = client.beta.sessions.create(
    environment_id=env.id,
    agent={"type": "agent", "id": agent.id, "version": agent.version},
    vault_ids=[vault.id],
    title="Operate demo",
)
```

On every tool call, the API looks up the credential with the matching MCP server URL. The agent never sees the token itself, and you don't have to pass it on the request.